`tool_choice: {"type": "auto"}` is the Messages API setting that lets Claude Haiku 5.5 think before it uses a tool. Pair it with a prompt that says when the tool should be used.

```json
"tool_choice": { "type": "auto" }
```

Setting `tool_choice` to `any` or to a named tool forces the call, and the response then starts with the tool call and skips thinking. Whenever a response does contain `thinking` blocks, pass them back unmodified along with the tool results.